**First time doing OAuth. I finally have an access token from Zoom, so where does it go when I call the API?**

It goes in the `Authorization` header, after the word `Bearer`. The zoom-oauth skill in the partner-built Zoom plugin (anthropics/knowledge-work-plugins) shows this with a request for the user associated with the token:

```bash
GET https://api.zoom.us/v2/users/me

Headers:
Authorization: Bearer {ACCESS_TOKEN}
```

Note the difference from the request that obtained the token. In the skill's examples, token requests go to `https://zoom.us/oauth/token` with a `Basic` header built from the Client ID and Client Secret, while this API call goes to `https://api.zoom.us` and carries the access token with `Bearer`.